**A stream that seems stalled during reasoning**

After an upgrade from Claude Sonnet 5.5 to Claude Sonnet 5.6, a chat window that used to fill with summary text during reasoning can sit waiting instead. Streaming hasn't broken: the remainder of the response continues to stream. What moved is the thinking summary, which the newer model returns only once the reasoning is over. The fix belongs in the client, which should indicate progress and keep the wait from causing a timeout. The affected requests are those that set `display: "summarized"`.